**After moving our agent to Claude Sonnet 5.6, some `thinking` blocks between tool calls arrive completely empty. Our UI shows those notes to users. Is this a bug in my parsing?**

Empty blocks there match the default behavior of Claude Sonnet 5.6 on the Claude API. The notes that the model writes between tool calls are called progress updates, and this model hides the longer ones by default. An update that runs past a sentence or two comes back as a `thinking` block with nothing in it.

To receive the text of those longer updates, set the thinking display value so that they are shown. Plan for this when moving from Claude Sonnet 5.5, along with the other change on Claude Sonnet 5.6: thinking is always on.